**The `computer_toolset_20260801` toolset**

`computer_toolset_20260801` is the toolset required for computer use with Claude Fable 5.2. Anthropic's instruction is to switch to it in order to use computer use with that model:

```
computer_toolset_20260801
```

There is one stated exception. Amazon Bedrock, which is among the five platforms where Fable 5.2 is available, doesn't need the toolset.